**Building a first agent without knowing where to begin**

Kwame, a founder at a market research startup, wants to set up an agent that researches topics, using Anthropic's Managed Agents. He has never created one and would like to be guided through it.

In Claude Code, the bundled `/claude-api` skill offers `managed-agents-onboard` in three forms:

```text
/claude-api managed-agents-onboard
/claude-api managed-agents-onboard <url>
/claude-api managed-agents-onboard deep-researcher
```

The plain form walks through creating a new Managed Agent and predates v2.1.221. The other two need Claude Code v2.1.290 or later. Given a URL, Claude builds the Managed Agent that the page describes, such as a page in the Managed Agents docs. Given a quickstart name, Claude builds one of the Console's quickstart templates, such as `deep-researcher`.

Kwame picks the template form. If he types one word that isn't a template name, Claude lists the valid names.